**`"Agent"` and `"Task"` tool names in the TypeScript Claude Agent SDK**

`"Agent"` and `"Task"` are two names for the tool that Claude uses to invoke a subagent, a separate agent instance that handles a focused subtask. Current SDK versions emit `"Agent"` in `tool_use` blocks, while older versions emitted `"Task"`. A TypeScript detector therefore accepts either name as it walks the content blocks of each message streamed from `query()`. The content sits at `msg.message?.content`, because the SDK message wraps the Claude API message.

```typescript
const msg = message as any;
for (const block of msg.message?.content ?? []) {
  if (block.type === "tool_use" && (block.name === "Task" || block.name === "Agent")) {
    console.log(`Subagent invoked: ${block.input.subagent_type}`);
  }
}
```